`limited` mode restricts a Claude Managed Agents (beta) cloud sandbox to the hosts in `allowed_hosts`, and it is the mode to use unless the agent must reach sites you cannot list in advance. Three habits go with it: keep the `allowed_hosts` list explicit, grant only the minimum network access the agent requires, and audit the allowed hosts regularly. The alternative, `unrestricted`, carries risks that you should read about before adopting it.